## `urlPolicy` and request interception

`urlPolicy`, in the Anthropic TypeScript SDK's beta browser toolset (`browser_toolset_20260801`), sees only the address the model asks for. Redirects, subresources and navigations that a page starts never reach it, so the driver has to intercept requests itself. The toolset does not expose the policy, so the driver stores it and calls it from its request handler. Keep the `await`: an async policy refuses nothing unless awaited. Abort the request on any exception, and report a refused page-started navigation as a `{ type: 'navigation_refused' }` state change.

```ts
// in the driver's constructor
this.policy = options.urlPolicy;

// in the driver's request handler
await this.policy?.({}, url);
```